**Defining a release notes project for all users**

To hand every user of Claude Desktop on third-party platforms (3P) a project that drafts release notes, an administrator writes one JSON object with an identifier, a name, a description, and the instructions for Claude:

```json
{"managedProjects": [{"id": "release-notes", "name": "Release notes", "description": "Draft release notes in the company's format", "instructions": "Write one short paragraph for each change, and name the team that made it."}]}
```

The fields are `id`, `name`, `description`, and `instructions`, and the object sits in the array under the `managedProjects` key. Only Claude Desktop 20.10192.0 and later recognize that key, so devices need the update first.